A user who prefers a token to a browser login can get one from hPanel and set it as `HOSTINGER_API_TOKEN`. The other route is an OAuth sign-in in the browser, done on first use. These are the two authentication options for the Hostinger Connector, the Claude Code plugin that lets Claude deploy, manage and monitor Hostinger services.